**Who last edited this memory, and when?**

*Several people on my team write to the same Claude API memory store. I can see a timestamp on each memory but no author. Where is that?*

The time is on the memory and the author is on the version. A memory object in the Claude API's beta memory stores has `created_at`, when it was created, and `updated_at`, when it was last changed. Both use RFC 3339 format, like `2019-12-27T18:11:19.117Z`.

To learn who made the last change, take the memory's `memory_version_id`, a `memver_...` value pointing to the memory version that holds the current content. Then look at `created_by` on that memory version.